# Test plan: request mistakes that Resumable Messages rejects

This plan checks a client's handling of 400 errors from Resumable Messages, a Claude Platform beta enabled with `resumption-2026-10-08`. A resumption token lets a later request resume an unfinished turn, and it restricts what that request may change.

**Model under test.** Pick a supported model: claude-opus-4-8, claude-opus-5, claude-opus-5-5, claude-opus-5-6, claude-sonnet-5, claude-sonnet-5-5, claude-sonnet-5-6, claude-haiku-5-5, claude-fable-5, claude-fable-5-1, claude-fable-5-2, claude-mythos-5, claude-mythos-5-1 or claude-mythos-5-2.

**Case A: the request drifted.** Simulate `resumption_request_changed`. The API returns it when `max_tokens` is too low, or when a block, the user profile, a beta header or a field differs from what the token allows. Reordered keys can be enough, so check any code that rebuilds the JSON. The client passes if it corrects the request and keeps the same token.

**Case B: the token was damaged.** Simulate `resumption_token_invalid`, which signals a token that is malformed or wasn't issued by Anthropic. The client passes if it sends the token exactly as received, with no changes.

**Case C: two kinds of token were confused.** Simulate `resumption_token_required` for a request that has a fallback credit token and lacks a resumption token. Fallback credit tokens originate in requests that did not use Resumable Messages. The client passes if it sends the retry without `resumption`, matching the original request.

Cases A and B both end with the original resumption token being sent, but the repair falls in different places. In A the surrounding request is wrong, and in B the token value is wrong. Case C involves no resumption token at all.